**Does a trailing slash stop a vault token from being used?**

No. When the URL on a Claude Managed Agents vault credential ends in a slash and the agent's declared MCP (Model Context Protocol) server URL does not, the two still pair up. Capital letters in the scheme or host and a spelled-out default port are harmless too, because the comparison is not byte-exact. The differences that matter are another path, another subdomain, or a port other than the default. This is the normalized matching applied to `mcp_server_url`.